To pick a conversation back up from a summary Claude wrote, an application swaps out the messages it submitted for summarizing and stores the assistant message that came back instead. Editing the summary text or trimming its signature is not allowed; it is resent as received. All subsequent requests lead with that summary, include it once only, and keep sending the beta header `compact-2026-09-04`. The object being carried forward is the `compaction` block of on-demand compaction in the Claude API. In Python, with `summary` as the compaction response:

```python
history = [{"role": "assistant", "content": summary.content}]
```